**Question:** A blog post I'm reading calls Claude Sonnet 4.5 Anthropic's "best model for complex agents and coding." Should I take that as the current ranking?

**Answer:** Treat it as a dated statement. That wording comes from the launch of Claude Sonnet 4.5 on September 29, 2025, when Anthropic described it as its best model for complex agents and coding, with the highest intelligence across most tasks. Other launches followed. Claude Opus 4.5 arrived on November 24, 2025, described as Anthropic's most intelligent model at that time, and Claude Sonnet 4.6 arrived on February 17, 2026. The blog post quoted the Claude Sonnet 4.5 launch description accurately, but the description applied to the lineup of late September 2025.